The `memory/` directory created by the `start` skill of Anthropic's productivity plugin is Claude's deep memory, and it is laid out in four parts:

- `memory/glossary.md`: the full decoder ring of acronyms, terms, nicknames and codenames
- `memory/people/{name}.md`: individual profiles
- `memory/projects/{name}.md`: project details
- `memory/context/company.md`: teams, tools and processes

Claude writes these files from everything gathered during the memory bootstrap.